A leaked token that forces an app to cut its access for one user, a previously working refresh that now fails, a user asking if the app is linked to their Claude account, and the storage of refresh tokens all point to one concept in Sign in with Claude (beta): the sign-in connection, which records the lasting app-to-account link. Two other situations lead elsewhere. Needing a user's details only at sign-in calls for the ordinary sign-in procedure, and an organization linking the app for billing is a matter of managing linked customers.